# Design note: storing update events from the Claude API compliance activity feed

**Context.** We copy activities from `GET /v1/compliance/activities` into our own tables. Two families of update events describe change differently, so one table layout does not fit both.

**Plugin directory submissions.** A submission is a request to list a plugin in the public plugin directory. The feed records its creation, update and deletion on the API platform under three types, and they share `submission_id` (for example "psub_01HX...") as a key.

| Type | Field beyond `submission_id` and the common fields |
|---|---|
| `platform_plugin_directory_submission_created` | `plugin_name` |
| `platform_plugin_directory_submission_updated` | `status` |
| `platform_plugin_directory_submission_deleted` | none |

The name of the plugin arrives only with the created event, so we join later events to it by `submission_id`. The `status` string is the submission's status after the update. The event has no field for the earlier status, which means that we derive a transition by comparing with the previous update we stored for the same submission.

**Service accounts.** A `platform_service_account_updated` event can describe both sides of a change. Each entry in its `updates` array names the changed field in `type` (`description`, `organization_role` or `unspecified`) and supplies `previous_value` and `current_value` as strings. The array is optional.

**Decision.** Submission updates get one row per event, holding `submission_id` and `status`. Service account updates get one row per event, keyed by `service_account_id`, plus a child row for every `updates` entry. An event without the array keeps its parent row and has no children.